**A private repository missing from search**

Gideon administers Claude Tag at a large company with dozens of connected GitHub accounts and one GitHub App install that holds several thousand repositories. Earlier in the autumn he searched the admin settings for a private repository that a team had asked about and got no match, so he noted it on a list to revisit.

It is worth searching again. The Claude Code 2.1.302 release, dated October 16, 2026, improved repository search in Claude Tag admin settings in two ways. Search came to cover up to 100 connected GitHub accounts, and it began finding private repositories past the first 5,000 of a GitHub App install.

Gideon opens Claude Tag admin settings and repeats the repository search. The stated coverage stops at 100 connected GitHub accounts, which matters only if his organization connects more than that.